**Q: I'm not a designer and have no vocabulary for this stuff. There's an app on my phone whose look I adore. How do I explain that style to Claude when it builds mine?**

Show it rather than describe it. Take a screenshot of the app you love, upload it to Claude, and write "Make it feel like this." A picture used as a quick reference gives Claude more to work with than describing an aesthetic from scratch, so you don't need the design terms. It's worth the small effort, because direction about the aesthetic produces dramatically better results when Claude builds more sophisticated app designs. Pair the screenshot with your description of what the app should track or organize.